**Footnote numbers that open up**

Yuki is a front-end developer on a travel agency's trip-planning assistant, which answers from destination brochures using Claude on Google Cloud's Vertex AI. The current design dumps a list of brochure names under every reply, and travelers can't tell which sentence matches which brochure.

Claude's citations feature supports a better interface. The back end adds a `title` and `"citations": { "enabled": True }` to each document block in Python, and Claude returns structured content with citation information. Yuki can then place numbered references in the response text and link each number to the details of its citation, such as `document_title`, `cited_text`, `start_page_number` and `end_page_number`. A traveler who hovers over or clicks a number sees exactly which document and pages Claude referenced, which helps them verify the information and builds confidence in the response.